Being unable to change a plugin in Claude can come down to where it came from. Editing is off limits for any plugin managed by your organization and for any plugin a teammate has shared with you. Of the three plugin origins, two remain open to your edits, namely Anthropic's pre-built plugins and those you added or built yourself. The third origin is organization-provisioned plugins.